# Tutorial: taking one Claude Managed Agents agent off fast mode

Suppose a triage agent in Claude Managed Agents runs on Claude Opus 4.8 with `speed: "fast"`. Anthropic removed fast mode for that model on November 30, 2026, and requests to `claude-opus-4-8` carrying the setting began to return an error.

**Step 1: choose the model.** If speed matters most, the route is Claude Opus 5.5 with `speed: "fast"` kept. That model was also the recommended successor to Claude Opus 4.5, deprecated on November 23, 2026. This tutorial takes the other route and stays on Claude Opus 4.8, which remained available.

**Step 2: write down the current model settings.** You need the list because the update must restate each setting that you want to keep.

**Step 3: send the update.** The `model` object leaves `speed` out and repeats everything from step 2 that should survive.

**Step 4: adopt the new version.** The update creates a new agent version. Getting it into use takes the same changes as when a model is retired, so the job is unfinished until those are made.

**Step 5: look beyond the agent.** Two other places can hold the setting. Direct Claude API requests need the field removed:

```json
{ "model": "claude-opus-4-8", "speed": "fast" }
```

becomes

```json
{ "model": "claude-opus-4-8" }
```

Both fragments show only the relevant fields. The second place is fallback configuration. When fast mode requests can fall back to Claude Opus 4.8, through server-side fallback or the SDK middleware, check what that model's fallback entry sets for `speed`.